The Contract Reasoning skill in Anthropic's Claude for Healthcare plugin is, according to its README, single-user and local-only today. The contracts it reads must sit on the local filesystem of the same machine that runs the skill's documents server. The README describes MCP connectors and other data-access patterns as planned.